Getting skills back after compaction in Claude Code, Anthropic's agentic coding tool, takes sending Claude the complete list of skills again. One command does that job, and from version 2.1.299 its wording tells the user that it re-sends the full skill list to Claude. The command to run in this situation is `/reload-skills`.